Many people can work with an AI agent, but only a small, named group should govern what it can access and how it behaves, which is why users and admins are best named separately. Before the agent is created, its purpose, instructions, and jobs should be written down, much like a plan for a new hire's first quarter. Its readable projects and documents, its applications, and its allowed actions also need deciding. These recommendations come from Anthropic's article "Agents you can coach: how Asana builds human-agent teams with Claude."